# Worked example: which Claude Tag channel rule sets the environment?

A Claude Tag channel rule matches Slack channels by name, attaches bundles of access, and can choose a self-hosted environment for new sessions. Suppose an organization has three rules, each with a bundle and an environment:

| Rule | Applies to | Pattern | Environment |
| :- | :- | :- | :- |
| 1 | All workspaces | `inc-*` | A |
| 2 | All workspaces | `inc-db-*` | B |
| 3 | Sales workspace | `inc*` | C |

**`inc-db-outage` in the Engineering workspace.** Rules 1 and 2 match and share a scope. Claude uses the pattern with the most non-wildcard characters, seven against four, so new sessions start on B.

**`inc-db-outage` in the Sales workspace.** All three match. A rule on the channel's workspace is used before a rule for all workspaces, so C wins despite its shorter pattern. Bundles behave differently: rules for all workspaces and rules on the workspace apply together, and the channel's **Claude's access** table shows their bundles as rows next to any added directly. To change them, edit the rule, because a channel takes no rules of its own.

**`incoming-leads` in Sales.** Rule 3 matches because `inc*` lacks the separator. Writing `inc-*` would match `inc-1234` and leave this channel out.

**`inc-1234` with its own Environment setting.** The channel's setting outranks every rule. A public code channel, meaning a Slack channel dedicated to one piece of work, likewise follows the setting of the channel it was started from ahead of any rule.

One further case overrides the table: a rule doesn't replace a workspace or **Slack** page environment that is limited to some members or has been deleted.